The status badge in a travel planning app is meant to show what the main agent is doing. During big itinerary comparisons it flickers constantly and sometimes claims the agent has terminated while it is still working.

The comparisons are workflow runs in Claude Managed Agents dynamic workflows (beta, header `managed-agents-2026-04-01`), and each run has its own threads, one event stream per agent. As with any child thread, a run thread's lifecycle events are cross-posted to the primary thread. These are `session.thread_created` and the `session.thread_status_*` events; message events are not cross-posted. The thread's webhooks are sent too.

The badge is reacting to status events from the run's threads. The fix is to compare `session_thread_id` on each status event and update the badge only for the primary thread's. To show a worker's messages, the app reads or streams that thread itself.